**Q: I just installed Anthropic's Claude for Manufacturing plugin. What happens when I say "set us up", and what if I can't answer everything?**

That phrase starts the `onboarding` skill, as do "configure the plugin" and "our shifts changed". It tests which of your systems are reachable, finds the folder where your scheduled exports land, and confirms what each file is. It also pins down your shift pattern and where the production day starts, and learns what your plant calls things. At the end you get a list of anything still missing, along with the skills each gap limits. Unknowns are deferred and never block setup, so "I'd have to ask" is a complete answer. The plugin lives in the claude-plugins-official repository as a reference implementation that is not actively maintained or monitored.